An operating partner at a buyout fund has a board meeting with a packaging company the fund owns. She has the latest numbers and wants to know whether the business is tracking its plan, and where it is slipping.

Anthropic's GitHub repository anthropics/financial-services includes a command for this job. The `portfolio` command in its private-equity vertical plugin, a bundle of skills, slash commands and data connectors, is described as "Review portfolio company performance." It is defined in `plugins/vertical-plugins/private-equity/commands/portfolio.md`.

The command tells Claude to load the `portfolio-monitoring` skill and analyze the company's performance against plan. That analysis covers three things: KPIs (key performance indicators), variances and red flags.

The repository's README states that nothing in it is investment, legal, tax or accounting advice, and that users are responsible for verifying outputs. The partner therefore checks the analysis herself before the meeting.